**Q: I've got a PR review prompt that I want to run every night, but also when our deploy script fires, and whenever someone opens a new pull request. Do I need three copies of the same Claude Code scheduled task?**

One is enough. A Claude Code cloud scheduled task (formerly a routine) can have one or more triggers attached, and it can combine different types. For your PR review task, attach a schedule trigger for the nightly run, an API trigger so that the deploy script can send an HTTP POST with a bearer token to the task's own endpoint, and a GitHub trigger that reacts to new PRs. All three start the same saved prompt, repositories, and connectors. The feature is in research preview and may change.